The operating system and the browser's enterprise policies are both places to look when a Zoom Probe SDK app finds no mic, camera or speaker. Privacy settings at the OS level need to permit browser device access, and enterprise policies applied to the browser must not be blocking media device enumeration. The Zoom plugin's "Probe SDK Common Issues" guide, in Anthropic's knowledge-work-plugins repository, lists these two among its checks for the symptom in which `requestMediaDevices` comes back with empty sets.